**Q: We're putting live captions into a Zoom Video SDK for Web app. How do I receive the transcribed text, and how can I tell a half-finished result from the finished one?**

Live transcription text comes through the `caption-message` event. Each payload has `text`, `displayName`, `done` and `userId`. The `done` flag answers your second question: `done=false` marks a partial, or interim, result, while `done=true` marks the final result. The event-handling guide in the Zoom plugin for Claude passes the full payload, flag included, to the app's `updateTranscription` function:

```javascript
client.on('caption-message', (payload) => {
  const { text, displayName, done, userId } = payload;

  // done=false means partial/interim result
  // done=true means final result
  updateTranscription(payload);
});
```